A team that runs Claude Code as an API customer through the Claude Console, rather than on a Claude for Teams or Claude for Enterprise plan, finds its usage metrics, spend tracking and team insights at platform.claude.com/claude-code. That URL is the Claude Code analytics dashboard for API customers. The claude.ai/analytics/claude-code address belongs to Teams and Enterprise organizations instead.